A 400 error greets the developer of a bike-shop service bot. She copied her summarizing settings, custom summary wording included, from ordinary requests into conversations that the API stores for her.

Those conversations are message threads, which are append-only. They accept threshold compaction (beta, the `compact_20260112` edit) in exactly one shape. `pause_after_compaction` must be `true`, `instructions` must be absent, and `trigger` may be set or left out. Every other variant is rejected with a 400.

```json
"context_management": {
  "edits": [{ "type": "compact_20260112", "pause_after_compaction": true }]
}
```

She removes `instructions`, adds the pause flag, and sends both beta headers, `message-threads-2026-08-12` and `compact-2026-01-12`. The model must support threshold compaction, as `claude-opus-5-6` does. This form works on the Claude API, Claude Platform on AWS, and Claude in Microsoft Foundry.